**Drift detection for Claude Tag: audit or something else?**

Something else, if by drift you mean Slack channels departing from configuration that your organization keeps itself. To check channels against your own stored configuration, sync settings from version control.

A Claude Tag settings audit serves other needs. It uses the Claude Tag API, a beta limited to Claude Enterprise organizations, to show which settings apply in each channel, which level supplies each value, and where Bundles (named sets of access such as connectors and repositories) are attached. Run one when a channel's behavior is unexplained, when you must find where sensitive access is attached, or when you need a report covering every channel.